A writer who wants to review a large rewrite of a Google Doc before it lands can see Claude's proposals as suggestion cards, which appear in a sidebar, highlight the affected passage, and can be applied or dismissed. Smaller fixes, such as a corrected sentence or a restyled heading, can be made in place with nearby formatting left untouched. Anthropic's Claude for Google Workspace add-on, announced in public beta on October 6, 2026, provides both kinds of editing.